**Q: I wrote a cleanup script against the Anthropic PHP SDK 1.21.0 that deletes Admin API keys. A colleague says that won't survive an upgrade. What changed?**

Your colleague is right. Version 1.21.0 (2026-12-14) added reading, updating and deleting Admin API keys, but version 1.24.0 (2026-12-21) removed the endpoint that deletes Admin API keys. The delete step of your script has no endpoint to call from 1.24.0 on.

The reported removal concerned only the delete endpoint. Besides reading and updating Admin API keys, 1.21.0 also added listing Admin API keys, filtering the API key list by type and principal, and the `key_type` field.